**Reading a version number: what each release of the Anthropic PHP SDK can change**

Two kinds of version are in play when PHP code calls Claude. The package version identifies the release of `anthropic-ai/sdk` that is installed. The API version, written like a date, is something that every request to the Claude API uses. The first determines the second.

The package follows SemVer (Semantic Versioning) conventions, in which the leftmost number of a version such as 1.0.0 is the major version. Requests sent through the SDK use whichever API version was current at the moment the installed major version was released. An update that stays inside one major version therefore leaves the API version where it was, and the route to a newer API version is an upgrade to a newer major version.

API version `2026-10-21` is a concrete case. SDK version 1.0.0 is the first release that uses it. An application on an earlier release reaches `2026-10-21` by upgrading to 1.0.0.

One qualification applies to what the package counts as breaking. The SDK includes PHPDoc type definitions, which are type annotations written in doc comments. They are non-runtime: they describe the code without taking part in its execution. The package classes improvements to these definitions as non-breaking, so they are not held back until a major release.

To summarize by type of change:

- A move to a new Claude API version comes with a new major version of the SDK.
- An improved PHPDoc type can come without a new major version.